`setCustomAccountName` and `setCustomAccountNameLabelTags`, the TRES Finance GraphQL mutations that set a contact's name and tags, work even for addresses that TRES has never seen in a transaction. According to the `tres-import-contacts` skill in the TRES Finance plugin for Claude Code, they create the address book entry regardless.

```graphql
setCustomAccountName(identifier: $identifier, labelValue: $labelValue)
setCustomAccountNameLabelTags(identifier: $identifier, tags: $tags)
```